Before any old exam is analyzed, several things need to be settled: the class in question, the number of the professor's past exams on hand, whether they belong to one course or several, whether some were take-home, open-book or another format variant compared with the coming exam, and what the current syllabus says. Gathering these answers is the intake step of exam-forecast, a skill in the law-student plugin of Anthropic's claude-for-legal GitHub repository.